`/run/cma-server/extension-files/` is the directory under which a self-hosted Claude Managed Agents server on Kubernetes finds the files for the `oauth_exchange` supplier, which gets short-lived tokens for a model gateway. Setup has three parts. Store the certificate files and any client secret in a Kubernetes Secret. Enter the Secret's name in the chart's `server.extensionFiles.secretName`. Finally, set `cert_file`, `key_file`, and `secret_file` to the paths of those files under that directory.

```yaml
auth:
  type: mtls
  cert_file: /run/cma-server/extension-files/client.pem
  key_file: /run/cma-server/extension-files/client.key
```